The Platform Zero Data Retention terms are accepted at portal.anthropic.com, and accepting them is the first step for an eligible platform that wants to offer zero data retention (ZDR) on Covered Models through separate Claude Console workspaces (Legacy ZDR). After accepting, the platform completes the required steps for each model by the dates Anthropic provides. Three situations call for checking with the Anthropic account team first: the terms don't appear in the portal, the platform uses Claude through a cloud platform, or it already signed ZDR terms outside the portal.